`ant beta:worker run` is the entrypoint of each per-session container in the self-hosted Docker demo of Anthropic's claude-quickstarts repository. A container running it has four jobs. It downloads the agent's skills. It serves the session's tools, which are `bash`, `read`, `write`, `edit`, `glob` and `grep`. It sends heartbeats for the lease on the work item, the unit of work that the host poller claimed. Finally, it exits 60 seconds after the session goes idle.